**Q: How big is the eval runner that `/author-commerce-evals` builds, and what's in it?**

It comes to a few hundred lines, written in your project's language. The `/author-commerce-evals` command of the commerce-builder Claude Code plugin (anthropics/commerce-agents) has the runner built in a set order of four parts. First is the live executor, which drives a shopping or merchant agent through a case's turns and records the outcome. Second are the scorers, one function for each `expected` field a case can assert, run over a recorded outcome. Third is the judge, a model that scores `rubric` cases. Last come replay and baseline, which re-score stored outcomes without API access.